**Keeping a long agent session cached when the toolset grows**

In the Claude Messages API, `tools` comes first in the cached prefix, so any edit to that array invalidates the prompt cache for the whole conversation. A long agent session avoids this by resending `tools` and its history exactly as before and putting the new tool at the end. Only that final message counts as fresh input. The mechanism is a `role: "system"` message with a `tool_addition` block wrapping a `tool_definition`, in beta under `inline-tools-2026-09-15`. The cache hit depends on `tools` containing at least one non-deferred tool; without one, the first such definition misses the cache completely.